A blank column appears in the activity log of a brewery's batch-tracking agent. The C# logger writes one row each time the agent calls one of the brewery's own tools, and the cell for the permission result is always empty.

On Claude Managed Agents on Amazon Bedrock (beta), those rows come from `agent.custom_tool_use` events. The events have no `evaluated_permission` field unless at least one custom tool has a `permission_policy` set. None of the brewery's tools had one.

The fix is to set `PermissionPolicy` on at least one custom tool and then read `EvaluatedPermission` from the events. Those are the C# and Go names. Java and PHP use `permissionPolicy` and `evaluatedPermission`, and Python uses the snake_case forms. When making the change on an existing agent, the developer sends the complete tools list, since an update replaces it.